Enrolling vulnerable, pediatric or critically ill patients carries a "Moderate-High" risk of an FDA clinical hold, the only one of six factors not rated high. The high ratings go to unsafe dose escalation or inadequate monitoring, manufacturing, stability or quality (CMC) problems, animal toxicology data that is inadequate for the proposed dose or duration, preclinical toxicology concerns left unresolved, and a mechanism with limited precedent. Claude uses this table, tied to 21 CFR 312.42, when assessing an investigational new drug application (IND) under the clinical-trial-protocol skill in Anthropic's anthropics/healthcare repository.